**Q: Shorter intervals are always better for a scheduled Claude Code routine, right? I'd rather it check too often than miss something.**

Not according to the Claude Code article "Loop engineering: Getting started with loops." Among its tips for managing token usage, it says a routine (a recurring job created with `/schedule`) should run no more often than you need it to. The rule it gives is to set the interval by looking at the thing you are watching and how frequently it actually changes. Something that changes constantly can justify a short interval, while something that changes rarely calls for a longer one.